A freelance translator remembers trying, some time back, to have Claude Cowork look up terms on a public glossary site. It meant installing an extension and letting Claude into her own browser. She asks a colleague whether that is still the only route.

It was until August 26, 2026, when Anthropic announced a browser built into Cowork on the Claude desktop app. Before then, giving Claude the ability to use the web in Cowork meant giving it access to the user's browser through the Claude in Chrome extension.

Anthropic explained the change this way: "a lot of web tasks don't need your browser, just a browser, and now Claude has one." A public glossary lookup fits that description. Anthropic added that Claude in Chrome is still the right choice when the work is on a page the user already has open.